**Switching to a cheaper model: will my cited search results stop working?**

*We built our RAG app on `claude-opus-5-5` and want to try `claude-haiku-4-5-20251001`. A colleague says those citable retrieval blocks are limited to the larger models.*

Your colleague is mistaken. On Claude Platform, search result content blocks (type `search_result`) work with every model, and both of the models you named are supported. These blocks carry your own retrieved text with a `source` and `title`, so that Claude can cite it the way it cites web search results. Changing models doesn't cost you the feature. One setting still matters whichever model you choose: citations on search results are off by default, so keep `"citations": {"enabled": true}` on each block.